Deployment prerequisites for the Claude Enterprise MCP tunnel stack on Docker Compose cover the machine, the account and two tools:

* **Machine:** a Linux host or VM running Docker Compose 2.24 or later
* **Account:** a user who has access to both Docker and `sudo`
* **Tools:** cosign 3 or later, and OpenSSL 3

These items apply to the deployment itself. The organization and its network have separate requirements, such as the Enterprise plan and access to MCP tunnels.